To learn how Anthropic handles personal data, a reader has three resources to turn to. Anthropic points to them in its answer about GDPR and related issues, after stating that it approaches data privacy and security holistically. One is Anthropic's Privacy Policy, another is its Data Processing Addendum, and the third is its set of Help Center articles.